The marketer for a language school has three puzzles. Her search ads may not match the pages they lead to, the same people may be seeing her banner too often, and some new students say they noticed an ad but never clicked it.

Anthropic's knowledge-work-plugins repository includes a marketing plugin whose `performance-report` skill names a paid advertising metric for each. Quality Score, which applies to search, is Google's relevance rating on a 1-10 scale and shows how well the ad, keyword and landing page align. Frequency is the average number of times a user sees the ad, and it signals ad fatigue risk. View-through conversions are conversions from users who saw an ad but did not click. They show the influence of display or awareness campaigns, which covers the students who enrolled after only seeing her banner.